**Q: I keep hunting for an `mcp_tools` field on the Claude Managed Agents agent object and can't find one. Where do MCP tools live?**

There's no such field. MCP (Model Context Protocol) configuration is spread over two arrays on the agent, both optional and both at the top level of the `POST /v1/agents` body.

`mcp_servers` holds the server connections. The MCP toolset goes in `tools` as one of its entries. That `tools` array is shared by three kinds of entry: the agent toolset, the MCP toolset and your custom tools. So an agent that uses an MCP server alongside a custom tool has the connection in `mcp_servers`, and both the MCP toolset and the custom tool in `tools`.